**Q: I'm new to the Claude API. My agent runs every step on Opus, even simple lookups. Can I split the work so cheaper models do the easy parts?**

Yes. The pattern is task decomposition: break the agent's task into pieces and assign each piece to the cheapest model that can handle it. Planning and judgment tend to warrant a bigger model, while execution is often mechanical enough for Haiku.

The Claude Cookbook's "Cost Optimization on the Claude API" (August 9, 2026) tries this on an auto-claims agent. Five Haiku subagents gather facts, and one Sonnet call picks the action. In the saved run it cost roughly 90% less than the Opus baseline but scored 9/10, against 10/10 for Opus working from the full underwriting manual. Check accuracy with an eval before adopting it.